Agents in Anthropic's GitHub repository anthropics/financial-services, titled Claude for Financial Services, are self-contained plugins that each own one workflow from end to end. An agent consists of a system prompt together with the skills it uses. Every agent has its own directory at `plugins/agent-plugins/<slug>/`, where the slug is the agent's short name, as in `plugins/agent-plugins/pitch-agent/`. Claude Cowork and the Managed Agent wrapper both reference that one directory, so the two ways of running the agent use the same files.